A communications manager at a logistics firm wants her analysts to build interactive outputs from their Claude Code and Cowork work, while the regional staff should only review what gets sent to them. The firm is on a Claude Enterprise plan, so the Artifacts capability in custom roles fits. A role that grants Artifacts lets its members create and publish artifacts from Claude Code and Cowork and share them within the organization.

An admin can turn Artifacts on in the analysts' role and leave it off in the regional role, using the Capabilities tab under Organization settings > Roles. Regional staff without the capability can still open artifacts shared with them, comment on them, and change their data, up to Contributor access. They can't create, edit, publish, or share artifacts. Custom roles apply only to members whose role is set to "Custom."